**`tool_change` events and the `mid-conversation-tool-changes-2026-07-01` beta**

`tool_change` events, together with tool addition and tool removal blocks, were added to the Anthropic Python SDK in version 0.120.0 on 2026-07-24. The `mid-conversation-tool-changes-2026-07-01` beta came in the next release, version 0.121.0, on 2026-08-07. The date in the beta's name, 2026-07-01, is earlier than the SDK release that added it.